`/brief` is the command in the Legal plugin for Claude that generates contextual briefings for legal work, and it corresponds to the skill named `brief`. It produces three kinds of briefing: a daily brief, topic research or incident response. One stated use is at the start of the day, when someone needs a scan of legal-relevant items across sources such as email and calendar.